**How to hand off a task to a Claude Code cloud session and claim the launch credit**

Claude Code cloud sessions run on Anthropic-managed cloud infrastructure, so a task continues without your own machine staying open. These steps cover starting one and, for existing Pro and Max subscribers, claiming the one-time credit that Anthropic offered for cloud sessions.

**1. Pick a starting point.** There are four ways to begin a cloud session:

- Go to claude.ai/code.
- Open the Code tab in the Claude mobile app.
- Use the desktop app.
- Run the command below.

```
claude --cloud
```

**2. Hand off the task and step away.** The session keeps working when your laptop is closed. You do not need to leave your computer open until the work finishes.

**3. Claim the credit if you are an existing Pro or Max subscriber.** The one-time credit is $100 on Pro and $250 on Max. You can claim it at claude.ai/code/claim-credit, or in the CLI (the command-line interface) with this command:

```
/claim-credit
```

**4. Keep the two dates apart.** The claim must be made by October 7, 2026. The credits themselves expire on November 4, 2026. The first date limits when you can claim, and the second limits how long the credit lasts. Terms apply to the offer.